A technician is completing a table of design alternatives for a study where lighter is better. One model gave no weight, and he is tempted to type 0 so the cell is not empty.

The variant manifest contract in Anthropic's claude-for-manufacturing plugin rules that out. The manifest lists design variants for the `trade-study-report` skill, and each row's `properties` object holds whatever values the CAD model could compute, each carrying its unit:

```yaml
properties:
  mass: { value: 0.412, uom: kg }
  volume: { value: 152.6, uom: cm3 }
  bounding_box: { x: 180, y: 96, z: 42, uom: mm }
```

A property the model could not compute is absent, not zero. The contract's reason is that a variant with `mass: 0` reads as massless rather than unmeasured, and it would win a lower-is-better weight criterion outright. He leaves `mass` out of that row entirely.